**Seeing fast mode in Claude Code telemetry**

Visibility into fast mode is the reason Claude Code 2.1.41 put a new attribute on its OTel events and trace spans; the attribute is called `speed`. The feature it makes visible had arrived a few releases before, when Claude Code 2.1.36 opened fast mode to the Opus 4.6 model.